# Choosing where Claude Science runs your code

Claude Science (beta) in Claude runs code in the cloud by default, but it can also use hardware you control. The choice depends on the size of the job and the software it needs.

**Smaller jobs on your own computer.** Use the Claude desktop app on a Mac, a Linux computer, or a Windows PC. Enterprise members need their admin to turn this on first. On a Mac or Windows PC, code runs by default inside a virtual machine that is kept apart from your other software and from files you haven't added. It can read and save files in the folders you add to the chat.

**Jobs that need software you already installed.** Run the code directly on the computer. This works on an Apple silicon Mac, a Linux computer, or a Windows 11 PC, and on Team and Enterprise it works once your admin allows it. Your files are less protected this way than in the virtual machine.

**Large files, large jobs, or GPUs.** Connect a server or cluster instead. A lab machine qualifies if it runs Linux, including Windows Subsystem for Linux (WSL), or is an Apple silicon Mac. Any machine you used with the standalone Claude Science app has to be connected again, by remote control (recommended) or by SSH. On Team and Enterprise, these connection options aren't available to every organization yet.

**Large files or a GPU on your own computer.** Connect your own Apple silicon Mac or Linux computer the same way you would connect a server. Claude then works with large files where they are and can use the computer's GPU, which takes extra setup on a Mac. On Windows, connect to WSL.